A consultant resumes yesterday's Claude Code session and the changes pane appears before he types anything. The cause is the `session.start` hook of the diff mod, the `/diff` plugin. Off its dispatch, the hook reads the transcript, and for a resumed session whose turns edited files it opens the pane as the first edit would.

The same hook does the plugin's setup. It binds the engine once and registers `/diff`; in a session where another `/diff` is listed, the plugin stays idle. It asks `vcs.detect` for the git root its directory is under, or uses the directory itself where none is named, and keeps that through `/clear` and `/resume`. The hook runs no git, because `/diff` or the first edit pins the repository there when it comes.